A developer on a logistics team wrote her own classes to describe the failures that the Claude API can report, one for bad credentials, one for too many requests, and so on. A reviewer asked whether the library already ships such definitions.

It does. The shared types of the Anthropic Python SDK are imported from `anthropic.types`. The general error types are `ErrorResponse`, `ErrorObject`, `ErrorType`, `ErrorDetails` and `APIErrorObject`. The per-category types are `AuthenticationError`, `InvalidRequestError`, `BillingError`, `GatewayTimeoutError`, `NotFoundError`, `OverloadedError`, `PermissionError` and `RateLimitError`. Each category also has a matching type whose name ends in `ErrorObject`.

```python
from anthropic.types import (
    ErrorResponse,
    AuthenticationError,
    AuthenticationErrorObject,
    RateLimitError,
    RateLimitErrorObject,
)
```

Her two example classes correspond to the authentication and rate-limit categories imported above. The naming pattern holds for the rest, so `BillingError` pairs with `BillingErrorObject` and `OverloadedError` with `OverloadedErrorObject`.